**Is Superpowers just a test-driven development plugin for Claude Code?**

No, test-driven development (TDD) is only one part of it. The Superpowers plugin supplies a set of composable skills, meaning skills that can be combined, in five areas: test-driven development, systematic debugging, brainstorming, subagent-driven development with built-in code review, and authoring new skills. So besides the testing workflow, Superpowers gives Claude Code a method for tracking down bugs, a way to work through ideas before coding, a subagent-based development approach that has code review built in, and the ability to write additional skills.